**Which MCP Registry metadata can change**

Most of what the MCP Registry holds about a server generally stays as it is. A server can, however, later be marked `"deprecated"` or `"deleted"`, to name two examples. A downstream service that keeps its own copy of the registry, known as an aggregator, is advised to track these changes for every server it stores. The field that carries them is `status`. The registry itself is in preview, so data resets may also occur before general availability.